**Email or ID as the join key for local session records?**

*My warehouse joins Compliance API local sessions to people on `user.email_address`, and some rows no longer match.*

Join on `user.id`. In the Compliance API's local session objects (Claude Enterprise sessions that ran on users' machines), `user.id` is always populated and remains after the account is deleted. `user.email_address` is nullable. You get `null` once the account has been deleted, and also when the person is no longer a member of any organization your Compliance Access Key can read. Make your workspace column nullable too, since `workspace_id` is `null` for a session that had no associated workspace:

```json
{
  "workspace_id": null,
  "user": {
    "id": "user_01HqRsTuVwXyZaBcDeFgHiJk",
    "email_address": null
  }
}
```